On her first day with an inherited Model Context Protocol (MCP) server, Hana must change which web address a tool calls. She sees titles, descriptions and schemas everywhere and cannot tell which part does the real work.

She is looking for the tool execution handler, the part of an MCP server that is responsible for actually executing the logic of each tool. In the official weather server example for the TypeScript MCP SDK (2.0.0 or higher), it is the async function passed as the last argument to `server.registerTool()`:

```typescript
server.registerTool(
  "get_alerts",
  { /* title, annotations, description, inputSchema, outputSchema */ },
  async ({ state }) => {
    const stateCode = state.toUpperCase();
    const alertsUrl = `${NWS_API_BASE}/alerts/active/area/${stateCode}`;
    // fetch the data, then return content and structuredContent
  },
);
```

The first two arguments name and describe the tool. The URL is built inside the async function from `NWS_API_BASE`, a constant set to `"https://api.weather.gov"`, so Hana makes her edit there.